An agency's project-planning tool turns a client brief into a roadmap, and account managers want a duration beside each item. The developer was about to write a lookup table of typical task lengths and a special prompt to go with it.

Claude Opus 5.6 can estimate how long its own work will take without any prompt changes. You can simply ask, either about one task or about an entire roadmap. Two limits apply. The estimates are rough, and they usually assume that Claude Opus 5.6 itself does the work. When the agency's staff will carry out the tasks, the prompt has to say so:

```text
Estimate how long each item on this roadmap will take. Our human designers and engineers will do the work.
```

Without the second sentence, the durations would likely describe the model's pace. The tool should present either kind of figure as approximate.